**Q: What's the URL for pulling down an artifact's content with the Compliance API?**

A: Send a GET request to `/v1/compliance/apps/artifacts/{artifact_version_id}/content`. This is the Download artifact content endpoint of the Claude API's Compliance API. Replace `{artifact_version_id}` with the ID of the artifact version that you want, and put the path after `https://api.anthropic.com`. For a version whose ID is `claude_artifact_version_abc123`, the request looks like this:

```
GET https://api.anthropic.com/v1/compliance/apps/artifacts/claude_artifact_version_abc123/content
```

Note the trailing `/content` segment after the ID, and note that the method is GET. The response is the full text content of that artifact version.